**I'm matching some slides to the Tech Innovation theme from Anthropic's theme-factory skill. It's four colors in total, right? Could you give me the hex codes?**

Yes, there are four. The Tech Innovation theme, defined in the theme-factory skill of Anthropic's anthropics/skills GitHub repository, lists this palette:

- Electric Blue: `#0066ff`
- Neon Cyan: `#00ffff`
- Dark Gray: `#1e1e1e`
- White: `#ffffff`

Each color has an assigned job. Electric Blue serves as the primary accent and Neon Cyan as the highlight, while Dark Gray supplies deep backgrounds and White supplies clean text and contrast. Together they make up the high-contrast look that the theme intends for technology presentations.